# Message reference: plugin and hook notices in Claude Desktop SSH remote sessions

In an SSH remote session, Claude Desktop copies plugins from the device to the host that runs the Claude Code engine. These notices concern those plugins and their hooks.

| Message | Meaning |
| - | - |
| `A plugin from your organization runs without its hooks on <host>`, then a reason | The plugin runs on the host, but its hooks stayed on the device. |
| `A plugin from your organization has hooks that can’t be sent over SSH, so it runs without them on <host>.` | The plugin runs on the host without its hooks. |
| `Managed settings on <host> block desktop skills and plugins.` | `disableSideloadFlags` is `true` on the host. No plugin loads from the device, and hooks set up on the host keep running. Before Claude Desktop 19.9903.0, the text starts `Desktop skills and plugins are off in this session.` |
| `A hook of the "<plugin>" plugin gave no usable answer, so it didn't check this action.` | Shown when a `PreToolUse` hook can't start. By default the action goes ahead, unless set up to block when a hook fails. |

Causes of the first two messages include a device configured by the Enterprise Admin Console, the Claude API as inference provider, and Code sessions that get `code` (not `cli`) settings from a Claude apps gateway. Another is device-side Claude Code managed settings that keep the plugin's hooks from running locally, such as a `strictKnownMarketplaces` list that doesn't allow its marketplace.

A quiet session isn't evidence that hooks ran, and hooks aren't guaranteed to run on a host. The `PreToolUse` notice appears the first time only, and the first two sometimes appear only the first time on a host. None appears where `allowManagedHooksOnly` or `disableAllHooks` on the device also stops plugin hooks in local sessions.